A language tutor named Olek has drafted a post that says "Try a free lesson" and links to his website's home page, where the free lesson is hard to find. He also plans to track clicks. Something feels off, and he wants the whole chain checked before publishing.

The skill for this is social-link-cta-review, found in the Social Posts Skills - Automations.app plugin on the Claude marketplace. CTA stands for call to action, the prompt telling readers what to do next. As its listing puts it, the skill assesses whether four things support a clear, honest next action: the organic post copy, the link intent, the destination and the tracking plan. In Olek's case those are his wording, what the link is meant to achieve, the home page it opens, and his plan for counting clicks.